# Worked Example: Outlining a Proposal for a Retiree

Suppose an advisor is pitching a retiree who wants income and has shared her current holdings. The `investment-proposal` skill in Anthropic's anthropics/financial-services repository gives Claude a six-section outline for the proposal.

**About Our Firm (1 page).** The page gives the firm's overview, history and AUM (assets under management) and explains the investment philosophy in plain English. It includes bios of team members relevant to her and the client service model, such as how often they meet and whom she calls.

**Understanding Your Needs (1 page).** Her goals and concerns are restated to show that the advisor listened. Key planning considerations from discovery follow, with a description of what success looks like for her.

**Proposed Investment Strategy (2-3 pages).** The recommended allocation and its rationale go into the skill's template:

```
| Asset Class | Allocation | Vehicle | Rationale |
|---|---|---|---|
| | | | |
```

The vehicles that the skill lists are ETFs, mutual funds, individual securities and alternatives. These pages also map the allocation to her goals and risk tolerance and set out a tax-aware strategy of asset location and tax-loss harvesting.

**Expected Outcomes (1-2 pages).** Growth is projected under conservative, moderate and optimistic scenarios, alongside a Monte Carlo (simulation-based) probability of meeting her goals and the risk metrics max drawdown and volatility. Both conditional items apply to her. Income projections are included because she is retirement- and income-focused, and a comparison to her current portfolio is included because it is known.

**Fee Structure (1 page)** and **Getting Started (1 page)** complete the outline.